The Walk level of the Maintain stage, as Anthropic's article "The path to an AI-native SDLC" describes it, starts when a metric goes outside its normal range. A script then launches Claude with read-only access. Claude investigates and writes an `intent.md`, and the service owner or on-call engineer decides whether to fix the problem now, schedule it or dismiss it. Claude Security (beta) scans code regularly, checks its findings and suggests patches for people to review.